A developer hoping to recover the full secret of an Anthropic API key by looking it up by ID will not get it back, even when authenticating with an Admin API key. What the example response offers instead is a shortened string, `sk-ant-api03-R2D...igAA`, with the middle left out. That string is the `partial_key_hint` field returned by the Admin API's Retrieve API Key endpoint, `GET /v1/organizations/api_keys/{api_key_id}`, an endpoint that never exposes a key's secret value.